A script that fires off many summarization calls at once can exceed the rate limit of Claude in Microsoft Foundry. Build it to retry rejected calls with progressively longer delays, the pattern known as exponential backoff. If the workload needs more capacity, the Azure portal and Azure support are where rate limit increases are requested. The error that signals this condition is `429 Too Many Requests`.